**Beginner here. How much text can a Claude model hold at once, and can I fill all of it with my prompt?**

The amount depends on the model. Most Claude models have a context window of 1M tokens, and some have a window of 200k tokens, so look up the figure for the specific model you call through the Claude API. The context window is all the text the model can reference when it produces a response. You shouldn't plan to fill it entirely with input, because the window has to hold both the conversation history and the new output Claude generates. Leave space for the answer when you size a long request.